A recruiter at a software company based in one state is extending two offers. One engineer will work entirely from home three states away. The other will split her week between home and the office. He assumes the head office location settles which rules apply.

Step 1 of the hiring-review skill, in the employment-legal plugin of Anthropic's claude-for-legal repository, says otherwise. The question is where the person will work: "Not where HQ is — where *they* are."

For the remote engineer, the skill says the home state or country governs. For the hybrid engineer, it is usually her home state, but the skill tells Claude to check the offer letter's choice-of-law clause, the term naming which jurisdiction's law applies. The skill cautions that such a clause may or may not hold up.